**Some of our MCP calls are slow. When a tunnel client shuts down during a Helm upgrade, how long do in-flight calls get? Could I give them ten minutes?**

Ten minutes is over the limit. In the Helm chart for the Claude Enterprise MCP tunnel stack, `gateway.drainSeconds` controls how much time a stopping tunnel client allows for open calls to end. The default is 60 seconds, and the highest value is 300 seconds, or five minutes.

To use the maximum, add the value under your existing `gateway` key in `values.yaml` and apply the change:

```yaml
gateway:
  drainSeconds: 300
```